**Does parenting under my own span work for session events too, or only for `Messages.Create`?**

*We send user turns to a session from C# and I'd love to see them under our job's OpenTelemetry span.*

It works for session events. With the Anthropic C# SDK, place the send inside the `StartActivity` block of your application's `ActivitySource`. The method sits under the SDK's `Beta` namespace, and `parameters` holds the `user.message` event:

```csharp
var source = new ActivitySource("MyService");

using (source.StartActivity("summarize_issues"))
{
    // parameters holds a user.message event.
    await client.Beta.Sessions.Events.Send(session.ID, parameters);
}
```

The resulting trace has your `summarize_issues` span containing the SDK span, which contains the Claude API span. Your tracer provider needs `"MyService"` added with `AddSource`, alongside `com.anthropic.sdk.csharp*`.